**Do documents and files in Claude projects have the same set of events in the compliance feed? I'm mapping them one to one.**

They don't line up exactly. `GET /v1/compliance/activities` in the Claude Compliance API has these project document activities: `claude_project_document_uploaded`, `claude_project_document_viewed`, `claude_project_document_updated` (content replaced in place), `claude_project_document_deleted`, `claude_project_document_access_failed` and `claude_project_document_deletion_failed`.

The project file activities are `claude_project_file_uploaded`, `claude_project_file_deleted`, `claude_project_file_access_failed` and `claude_project_file_deletion_failed`. Uploads, deletions, failed access attempts and failed deletion requests therefore pair up, while the viewed and updated types have no `claude_project_file_` counterpart. Each family also has a `bulk_deletion_audit_truncated` type for certain failed bulk deletions.